# How to point developer machines at a Claude apps gateway

The Claude apps gateway is a self-hosted service between Claude Code clients and your model provider, where developers sign in with corporate SSO. Administrators direct Claude Code to it through the per-OS managed settings file, deployed with MDM or written directly to disk.

1. Put three keys in the file, using your own gateway's address:

```json
{
  "forceLoginMethod": "gateway",
  "forceLoginGatewayUrl": "https://claude-gateway.internal.example.com",
  "parentSettingsBehavior": "merge"
}
```

2. Check that both login keys are present. Together, `forceLoginMethod` and `forceLoginGatewayUrl` make `/login` open straight on the **Cloud gateway** screen with the URL already entered. If you ship `forceLoginMethod` with no URL, the developer ends up at a "Contact your IT administrator" message, and the login picker in the terminal offers no gateway choice to fall back on.

3. Keep the third key. `parentSettingsBehavior: "merge"` allows Claude Desktop to pass the gateway's egress allowlist to the Claude Code sessions that it starts.

4. Tell developers what to expect. They run `/login` and press Enter to connect. The TLS fingerprint prompt for a first connection, which shows the fingerprint of the gateway's certificate, still comes up.

5. Warn them about the period before sign-in. As soon as the file lands on a machine, anyone who hasn't finished the gateway sign-in sees a message that administrator policy requires a Cloud gateway sign-in. One group is exempt: developers who choose a cloud provider with an environment variable such as `CLAUDE_CODE_USE_BEDROCK` don't need to sign in to the gateway.